The fallback rule in the DRAFT BRIEF of the math-proof `siege` skill decides what `proof.md` claims when the latest goal did not hold up. It applies if the newest [GOAL] line in the claims ledger is not PROVED, or is PROVED but lacks certification by two [AUDIT] lines and its written proof fails the judge's own check. If the ledger then holds, in force, a PROVED [GOAL] line for a different claim (a goal reached and later raised, the most recent if there are several), that proved goal becomes the main claim of `proof.md`.